**Why a model block may be ignored in Claude Code**

Two situations cause a version block to have no effect. The first is placement: outside managed settings, for example in user or project settings, Claude Code disregards `deniedModels` and `availableModelsMatch` and warns about it. The second is an old client, since releases before v2.1.283 ignore either key. Moving the keys into managed settings solves the first case. For the second, the setting that stops outdated Claude Code versions from starting is `requiredMinimumVersion`.